**Overriding the auto-compact window for a session**

To change the point at which Claude Code compacts automatically for one session, you don't need to edit the token count stored in settings, such as `{"autoCompactWindow": 500000}`. Two per-session overrides exist, and they have a fixed order. An environment variable wins over everything else here unless Claude Code ignores its value, a command-line size comes next, and the `autoCompactWindow` setting is last. The variable is `CLAUDE_CODE_AUTO_COMPACT_WINDOW`, and the flag that accepts the size is `--autocompact`.